**I'm used to job schedulers that requeue on throttling. If our 6 AM firing gets throttled, it'll just land a few minutes later, right?**

Not on a Claude Managed Agents scheduled deployment (beta). When a trigger is rate-limited, a failed deployment run with `session_rate_limited_error` is recorded immediately and no retry follows. The schedule's next attempt is its next occurrence, so a daily 6 AM job waits until the following morning. This Python SDK loop finds such runs:

```python
for run in client.beta.deployment_runs.list(deployment_id=deployment.id, has_error=True):
    if run.error.type == "session_rate_limited_error":
        print(run.created_at, run.error.message)
```

The rule concerns creating the session. Rate limits on API calls made inside a session are a separate case, and the session handles those itself.